**Q: Where do I find what the MCP Transports Working Group is focused on right now? And if their repo's mission statement lists something, does that put it in scope?**

Look in the GitHub repository modelcontextprotocol/transports-wg (https://github.com/modelcontextprotocol/transports-wg), where the Model Context Protocol Transports Working Group keeps its current technical focus, its proposal strategy, and supporting detail. On scope, the answer is no. The repository's mission statement offers supporting context, but it cannot widen the boundaries set in the group's charter, so the charter is what counts. As for output, the group produces four kinds of work: transport proposals, SEPs (the form in which an agreed solution is presented to Core Maintainers), implementation evidence, and guidance.